# How to accept or reject a checkpoint from the Access Transparency log

This procedure is for a verifier you write for the Access Transparency transparency log (beta), served by the Claude Platform Compliance API. A checkpoint is the log's signed commitment to all entries so far.

**1. Filter the verifier key set.** Derive each fingerprint locally by hashing the base64-decoded `public_key` with SHA-256. In Python:

```python
import base64
import hashlib

def fingerprint(public_key: str) -> bytes:
    return hashlib.sha256(base64.b64decode(public_key)).digest()
```

Keep a key only if you support its algorithm and its fingerprint is in Anthropic's Published key fingerprints table. Record the dates that the table gives for it.

**2. Compare the origin.** The first line of the checkpoint must match `axt.anthropic.com/<your organization UUID>` byte for byte. On a mismatch, reject it before any signature work.

**3. List the required keys.** Take the keys that the table shows as signing on the date of the fetch, regardless of what the key set holds. Remove any whose algorithm you do not support, and remove the ML-DSA-65 key before February 12, 2027. On a planned rotation's switch date, require whichever ECDSA key the checkpoint names, old or new.

**4. Check signatures.** For each required key, locate the signature line that is named for your origin and whose first 4 decoded bytes equal `key_hash`. Verify the rest of the bytes with `public_key`. A fresh checkpoint must pass for all required keys. One you saved earlier passes with a single valid signature from a key that was signing when you saved it.

**5. Reject a fresh checkpoint** when a required key is absent from the key set, when a required key's signature line is missing or fails, or when the required list is empty.